When a research group on a Claude Team or Enterprise plan wants Synapse's biomedical data search available to its members, the setup step belongs to an Organization Owner. The place to do it is the Connectors page inside Organization settings. Selecting Add there shows every available connector, and the one to locate and add for the team is Synapse.org.